The config README in Anthropic's GitHub repository anthropics/cwc-long-running-agents gives two options for unattended multi-session runs with its Claude Code hooks. One is to pair the config with the `ralph-loop` plugin, which lives in the anthropics/claude-plugins-official repository. The other is a wrapper script that calls the following command in a loop:

```bash
claude -p "continue from PROGRESS.md"
```